Wei's team ships a code review plugin, and he wants to test it on the same model his colleagues use daily while choosing separately which model marks the answers.

`claude plugin eval`, in Claude Code v2.1.269 or later, has one option for each role. `--model <model>` sets the model for the agent under test. Left unset, it falls back to each case's `model`, then to `ANTHROPIC_MODEL` if that is set, and finally to Claude Code's default. `--judge-model <model>` sets the model for the `llm` and `baseline` graders, two kinds of grader that score a run. Its default is the model for background tasks.

```bash
claude plugin eval --model <model> --judge-model <model>
```

Wei replaces each placeholder with the model he wants in that role.